Each morning a news-digest service sends a burst of article summaries to Claude in Microsoft Foundry. Partway through, calls begin to fail with `429 Too Many Requests`, and the developer's workaround is to rerun the whole job by hand.

On Claude in Microsoft Foundry, this error means the rate limit has been exceeded. The first remedy belongs in the application: implement retry logic with exponential backoff, which waits longer after each successive failure before trying the request again. The digest job can then retry the rejected calls without a manual rerun.

The second remedy is to consider asking for a higher limit. Rate limit increases for Foundry are requested through the Azure portal or Azure support. Foundry responses omit Anthropic's standard rate limit headers, so the developer manages rate limiting with Azure's monitoring tools.